During a busy nightly run, an engineer at a logistics firm launches several helper agents to analyze shipment logs. He worries that when one of them hits a rate limit, the error text will come back looking like the helper's findings and get passed along as analysis.

These helpers are subagents in the Claude Agent SDK: separate agent instances that a main agent, the parent, spawns through the Agent tool to handle focused subtasks. When a subagent finishes, the parent receives its final report. An API error that ends a subagent early, such as a rate limit, is never delivered as that subagent's result. In his nightly run, a log-analysis subagent cut short by a rate limit therefore does not hand the parent the error message as though it were the completed analysis.